Before rolling Claude Code out on Microsoft Foundry, a systems administrator drafts a setup script with a step labeled "stop sending crash and usage reports to the vendor." He wonders whether the step is needed.

The traffic he means is Claude Code's error reporting and telemetry to Anthropic. Both are off by default on four providers: Amazon Bedrock, Google Cloud (Google managed), Microsoft Foundry, and Claude Platform on AWS. His developers set `CLAUDE_CODE_USE_FOUNDRY`, which puts them on Microsoft Foundry, so those two kinds of reporting start out disabled.

The default does not mean that Claude Code never contacts Anthropic. Some traffic still reaches Anthropic on these providers, and there is a way to opt out of it. If his aim is wider than error reports and telemetry, he should review Claude Code's default behaviors for his API provider and apply the opt-out.